**Important instructions getting drowned out**

A prompt that has been tuned against an eval for many rounds can end up longer and weaker at once. The added lines are often vague advice that cannot be falsified; they consume tokens, and the instructions that do matter lose force among them. Hill-climbing on a Claude-powered app deals with this sediment in every round. The step that does so is the de-fluff pass.